Tool settings, approvals and budget on an agent in Claude Managed Agents (beta) don't apply to two kinds of Claude API call from sandbox code. The first kind uses an API key or access token from the session's organization, the one that runs the session. The second uses credentials from a trusted organization, which is another organization whose credentials you allow in your sandboxes. Never replace another organization's key with a session-organization credential for this reason. Calls made with a trusted organization's credentials also follow that organization's data retention, encryption and region settings.